Identical `cache_control` blocks belong in every Messages request of a batch when prompt caching is used with Claude's Message Batches API. The requests should also be structured to share as much cached content as possible. Hits remain best-effort, and these steps raise the odds. A shared text block in each request's `system` list looks like this in Python:

```python
{
    "type": "text",
    "text": "<the entire contents of Pride and Prejudice>",
    "cache_control": {"type": "ephemeral"},
}
```